Knowing how an eval lays out its results is needed before iterating on a Claude-powered app. A recent results file can show that layout when one is available. Otherwise a single execution of the eval reveals it, with the added benefit of demonstrating that the script functions. Either route satisfies this part of Step 0, the runnable-eval check in `/claude-api hillclimb`.